# Design note: rolling out Claude Code fast mode on a Team or Enterprise plan

**Goal.** Give developers fast mode, which trades higher per-token pricing for lower latency on supported models.

**Enablement.** Team and Enterprise organizations have fast mode disabled by default. An Owner has to enable it explicitly, at **Organization settings > Claude Code**, before anyone can use it. Until then, users who run `/fast` see "Fast mode has been disabled by your organization."

**Billing.** The organization pays for fast mode out of its usage credits, which allow billing beyond the plan's included usage. A member with billing access turns them on at **Organization settings > Usage**. Members lacking that access can run `/usage-credits`, and the admins receive a request. Once fast mode is in use, each developer can check personal usage-credits spend with `/usage`. This differs from Pro, Max and Ultra, where individuals turn credits on themselves and read the monthly total, fast mode included but not itemized, under **Usage credits** in **Settings > Usage** on claude.ai.

**Managed settings.** Two values that the organization may deploy produce the same "disabled by your organization" message, so support staff should know both:

- `fastMode: false` blocks turning fast mode on with `/fast`.
- `fastModePerSessionOptIn: true` refuses `/fast on` in every context apart from an interactive terminal session.

**Cloud sessions.** Fast mode works in them when the account has it available. Sessions on Anthropic-managed infrastructure qualify, and so do sessions on a self-hosted runner on the Anthropic API. The session's environment needs Claude Code v2.1.271 or later, and the requirements described above hold there as well.